Gemini MCP is presented in its Claude marketplace listing as "a safe, transparent bridge" between AI assistants and the Gemini digital-asset exchange. The listing says the plugin lets assistants reason over two things together, the market and the user's portfolio, while keeping the user "firmly in control." These descriptions are the listing's own wording on claude.com.